**How the legal-builder-hub setup interview ends**

The legal-builder-hub plugin, in Anthropic's GitHub repository anthropics/claude-for-legal, helps lawyers find and install community legal skills. Its cold-start-interview skill asks about the user's practice, recommends a starter pack, and then records the answers in a practice profile. The skill tells Claude to keep that profile short: it holds the profile itself, the list of installed skills and the registry preferences, laid out according to the template at `${CLAUDE_PLUGIN_ROOT}/CLAUDE.md`.

Once the profile is written, Claude is instructed to ask, "Want to see what I can help with?" A yes brings up a specific list of what the plugin does rather than a generic template. The skill's reasoning is that a single offer addresses two problems: the cold-start problem, where the user doesn't know what to do first, and the value-prop problem, where the user doesn't know what the plugin can do. The step is skipped when the user already named a concrete first task during the interview.

The list ends with a suggested first task: browse the registry, choose one skill that matches a current project, install it and see how the allowlist gate feels. A user who prefers not to choose can say what is on their plate and let Claude pick.

Claude is also told to advise connecting a research tool before the first installed skill that cites authority, if one of the installed plugins needs it, since without one the skills will flag every citation as unverified.

Finally, the closing message points to the configuration at `~/.claude/plugins/config/claude-for-legal/legal-builder-hub/CLAUDE.md`. It is a plain text file that the user can read and edit directly, and any interview answer can be changed later.